The AgentMail connector for Claude exposes its features over MCP, the protocol through which Claude calls the connector's tools. Its capabilities fall into six groups: inboxes, messages, threads, search, drafts and attachments. Inboxes are the agent's mailboxes, messages and threads cover individual emails and whole conversations, search finds text across them, drafts hold mail not yet sent, and attachments are the files that come with email.